**A one-off edit from the terminal**

Nadia is on call and notices that the credential store for her company's Claude agents carries a misleading name and no environment tag. She has a terminal and an Anthropic API key, and she does not want to write a program for a single fix.

The store is a vault, part of the Claude API's Managed Agents beta, where credentials are kept for agents to use during sessions. One curl call to Update a Vault changes both things:

```bash
curl https://api.anthropic.com/v1/vaults/$VAULT_ID \
    -H 'Content-Type: application/json' \
    -H 'anthropic-version: 2026-10-21' \
    -H 'anthropic-beta: managed-agents-2026-04-01' \
    -H "Authorization: Bearer $ANTHROPIC_API_KEY" \
    -d '{
          "display_name": "Example vault",
          "metadata": {
            "environment": "production"
          }
        }'
```

She sets `VAULT_ID` to the vault's identifier and `ANTHROPIC_API_KEY` to her key, which travels as a bearer token. She swaps in the name she wants; any metadata keys she omits are kept.